An analyst has corrected a figure in an investor memo stored in Papermark, and her files also need tidying, with a new folder and an outdated draft removed. She wonders whether Claude can work on individual files and folders or only on whole data rooms, the secure workspaces Papermark provides for deal documents.

The Papermark plugin for Claude lists tools at the file and folder level. Its document tools include `get_document` and `delete_document`. Versions are handled by `add_document_version` and `get_document_version`. The folder tools are `create_folder`, `get_folder` and `delete_folder`.

Papermark's Claude marketplace listing says users can upload documents and new versions through natural language, so she can ask Claude to add the corrected memo as a new version. The folder tools are separate entries from the data room folder tools, such as `create_dataroom_folder`.